**The customer column of the MCP tunnels shared responsibility model**

In the shared responsibility model for MCP tunnels on Claude Platform (research preview), which connect a workspace to private Model Context Protocol (MCP) servers, your organization handles:

- all content and traffic that transits the tunnel, and compliance with applicable third-party acceptable-use policies, including Cloudflare's
- adherence to the deployment guidance
- securing tunnel tokens and TLS private keys
- managing the server certificate and renewing it before expiry
- configuring OAuth on each MCP server
- restricting network access for the proxy (the routing component in your network) and the MCP servers
- notifying Anthropic if you suspect a breach